Mei, a front-end developer, has a half-formed idea about restructuring her team's component library. She wants to jot it down where her AI assistant can keep it, without showing it to colleagues until it is ready.

KoalaFix, a shared-memory connector in the Claude marketplace for software teams, offers the `save` tool for this. It keeps a new note as a private note that only she can see. One exception applies: a full export of her organisation includes the note, so privacy from teammates does not keep it out of that export. When the idea is ready, the `share` tool copies one of her private notes to the team. Sharing happens when she asks for it, and what the team receives is a copy of the private note.